**Self-hosted sandbox: a place custom tools can be served from**

A self-hosted sandbox gives Claude Managed Agents (beta) sessions an additional option for custom tools, the user-defined tools that Claude requests and doesn't run itself. For a session running in that kind of sandbox, the environment worker is able to serve custom tools from the sandbox. Among the tools it serves can be ones that wrap an MCP server located inside your own network. The option is tied to sessions that run in a self-hosted sandbox.